**Q: What exactly can my admin key do with Safety Cases? List, reply, see the prompts?**

List and reply, yes. Prompts take an extra step. On Claude Platform, a Console Admin API key with access to the beta Safety Cases API automatically gets two scopes:

| Scope | Allows |
| --- | --- |
| `read:compliance_review_cases` | Listing and reading Safety Cases and Safety Notices |
| `write:compliance_review_cases` | Responding to a Safety Case |

You don't pick these; they come with the key. Safety Cases and Safety Notices never hold a message's prompt or response, so the read scope doesn't show you that text. To read a flagged message, get an access token.